Tomás switched Claude Code so that it would stop asking about file changes, walked off to make coffee, and came back to find it waiting for approval to run his test script. He suspects the setting didn't take.

The setting worked. Claude Code's `acceptEdits` permission mode removes prompts for in-scope file edits and a few filesystem commands, and it can still ask in cases such as these:

* a path outside the working directory and `additionalDirectories`
* a write to a protected path
* an `rm` or `rmdir` recognized as a critical-path removal
* any Bash command that is neither one of the mode's auto-approved filesystem commands (`mkdir`, `touch`, `rm`, `rmdir`, `mv`, `cp`, `sed`) nor in the built-in read-only set

His test script falls under the last item. To pre-approve specific tools, he can add permission rules on top of the mode.